**How do I allowlist which MCP servers plugins can connect to in a 3P Claude Desktop deployment? Does it depend on having `managedMcpServers` populated?**

Use `allowedPluginMcpServers`, added for third-party (3P) deployments in Claude Desktop v2.2553.0 (2026-09-17). When it is set, Cowork, Chat and Code sessions connect only the plugin MCP servers whose URL matches an entry, and an empty list allows none. Servers from `managedMcpServers` and from organization plugins connect in addition to those matches. The allowlist applies even when `managedMcpServers` is empty. Plan for one side effect: when the key is set, the app also stops starting plugin MCP servers on the device, except for organization plugins.